Advanced-tier anomaly detection in Anthropic's Zero Trust for AI agents guide is machine learning-based behavioral analysis with contextual awareness. Organizations at this tier, the highest of three, deploy machine learning models trained on normal agent behavior. The analysis incorporates context that includes time of day, user activity and business cycles. Its aim is to detect subtle anomalies that threshold-based approaches, which alert when a metric exceeds a set limit, miss.